`Anthropic::MessageParam` in v2 of the Claude API Ruby SDK, which uses API version `2026-10-21`, is a union with one class for each message role: `Anthropic::UserMessageParam`, `Anthropic::AssistantMessageParam`, and `Anthropic::SystemMessageParam`. The beta `Anthropic::Beta::BetaMessageParam` is built the same way, as a union of its own three classes. Messages given as hashes stay exactly as they were.

```ruby
{role: :user, content: "Hello, Claude"}              # hash form, unchanged
Anthropic::UserMessageParam.new(content: "Hello, Claude")
```